**Reconnecting and re-allowing a remote control machine**

A machine connected to Claude Science with remote control can rejoin its chat on its own after sleeping or going offline, even days later, until you disconnect it. You must allow it again in certain cases: after it restarts, after the chat has gone three days without using it, or after as little as four hours when several of your chats are connected to it. On a machine running Claude Code 2.1.358 or earlier, the three days shrink to one.